**Q: Can't find a `stop()` or `cancel()` call for halting the agent in Claude Managed Agents (beta) with the TypeScript SDK. Where is it?**

Halting is done with an event, sent through the same method as any other session event. The type is `user.interrupt`:

```ts
await client.beta.sessions.events.send(sessionId, {
  events: [{ type: 'user.interrupt' }],
});
```

The interrupt goes ahead of pending user messages and forces the session into `idle`. In a multiagent session, leaving out `session_thread_id` interrupts every non-archived thread, including the primary, so pass that field to stop just one. If the session is paused at its budget, this call is accepted and ignored.